The non-EFS workspace, meaning the workspace without Enterprise Frontier Safeguards, receives a customer's requests after a platform on Claude Platform moves their traffic off EFS. It makes no use of the customer's own bucket or key. Storage, retention and Anthropic Human Review there follow that workspace's own settings. If the customer has a customer-held bucket, the bucket and any key remain attached to the customer's linked workspace after the move.